The Review level menu in the admin settings for Claude's Code Review is where the thoroughness of a review is selected. It lists three options: Quick, Standard (marked as the default) and Deep. As Anthropic's changelog explains, a level is chosen for each repository, and Owners are the ones who can make that choice.